Sending the same document to Claude in request after request means transmitting identical content repeatedly. To avoid that, a developer can store the document once in Anthropic's secure storage and afterward point to it with a unique ID. The feature that provides this is the Claude Files API, and the ID it hands back is the `file_id` that subsequent Claude API calls reference.